M&A materiality thresholds, the format of the disclosure schedule along with the issues memo template, and the cadence of the entity tracker are the settings that users of Anthropic's corporate-legal plugin revise most frequently once initial setup is done. All of them live in the practice profile, the plugin's editable config file. The claim comes from the closing note on changeability in the plugin's cold-start-interview skill.